**`data_retention_exemption`**

`data_retention_exemption` is one of four features listed in `programs.efs.features` on a customer's Claude Platform user profile. Under Enterprise Frontier Safeguards (EFS), it lets the customer's traffic use models that normally require data retention. Its entry contains a `status` of `active` or `inactive`:

```json
"data_retention_exemption": { "status": "active" }
```

The feature can become `inactive` even while the customer's overall `programs.efs.status` remains `active`.